**What's a good prompt for getting Claude Tag to stay on a design review until someone signs off?**

Paste a message like this in the Slack thread where the review is being discussed:

```text
@Claude every weekday, check the design review discussed in this thread. If it's gone two weekdays with no reviewer reply, nudge them here; when an approval lands, post that it's done. Done means approved, not just commented on.
```

Each part has a job. "Every weekday" sets how often Claude checks. "Two weekdays with no reviewer reply" says when to nudge, and "here" says where. The prompt then tells Claude to post once an approval lands, and the last sentence defines "done" as approved, so a comment alone doesn't count.